**Decision guide: call the Security posture endpoint again, or keep your own copy?**

Anthropic's Compliance API reports the state of an organization's security controls at `GET /v1/compliance/organizations/{organization_id}/security_posture`. Whether a new call or a saved response serves you depends on the question you are asking.

*You want today's state.* Make a new call with a Compliance Access Key that covers the organization and holds `read:compliance_org_data` or `read:org_audit`. Every control is evaluated when the request arrives, and the response stamps that moment in `evaluated_at`.

*You want last month's state.* Only a copy that you saved can answer this. A call stores no result, and the endpoint accepts no query parameters (any parameter returns 400), so you cannot ask it for an earlier date. Save each response body and file it under its `evaluated_at` value.

*You want to skip calls until someone edits a setting.* This shortcut misses changes. A result can move while every setting stays put, for instance because an end date has come or because Anthropic has changed the value it recommends. A saved response can go out of date with no action from your administrators.

*You worry that repeated calls will disturb attestations.* An attestation is the record held in an entry's `attestation` field, such as the one behind an accepted risk. Calling the endpoint ends none of them. The constraint on frequency is the rate limit: a 429 `rate_limit_error` means that the shared Compliance API limit or this endpoint's lower limit is used up, and you should wait for `retry-after`.

For trend reporting, combine the two approaches: call on a schedule and archive every response yourself.